Someone reviewing a finished `/claude-api hillclimb` run on a Claude-powered app needs to know what to adopt, how it compares with the starting version, why the result is credible and which alternatives were attempted. Those questions map to the headings **Recommended change**, **Versus baseline**, **Why trust this** and **What else was tried**. They appear below the final status table, which stays first in the file, and together they form the four-part executive summary of the final `narrative.md`.